**We've set up several RBAC Roles for a connector in our Claude organization. My understanding is that a member with the `managed` role only needs one of their roles to grant the connector, not all of them. Correct?**

That's correct. In the beta Claude organization API, a member whose organization role is `managed` can use a connector when any RBAC Role (role-based access control role) they hold grants it. Two qualifications matter. First, RBAC Roles limit only members whose organization role is `managed`; they do not restrict members with other organization roles. Second, a role's grant does not override the connector's own settings: the connector's `enabled` switch and its `tool_policies` still apply.